Bringing up an MCP tunnel on Claude Platform, a research preview feature, involves several steps: having a tunnel to attach to, producing a certificate authority (CA) and a server certificate, registering that CA, fetching the tunnel token, and storing the results in an output destination. One command performs the whole sequence, and it creates the tunnel itself when given no tunnel ID. That command is `setup init`, part of the `setup` binary in the `mcp-proxy` image.